**What does going over the bucket or workspace limit look like with customer-owned storage? An error banner?**

You get no banner. Anthropic limits both the number of buckets and the number of workspaces for customer-owned storage in Enterprise Frontier Safeguards (EFS, in beta). When you go over either limit, data doesn't arrive in your Google Cloud Storage bucket, and the Claude Console shows no error.

Since the Console won't flag the problem, have the conversation ahead of time. If you want more than one bucket, or you want many workspaces, talk to your Anthropic account team before you select a bucket in the Claude Console or attach one through the Admin API.